An SMS reminder vendor used by a hair-salon franchise authenticates with HTTP Basic, yet issues just one API key and no password. The franchise's developer wonders whether to invent a dummy password or repeat the key twice.

Neither is needed. A `basic` credential on a Claude Tag Bundle sends a username and password with HTTP Basic authentication, and some services take their API key in the username slot. Both `username` and `password` are required and secret, but `password` can be an empty string. The developer includes the field and leaves it empty rather than omitting it:

```json
{
  "type": "basic",
  "username": "YOUR_API_KEY",
  "password": ""
}
```

That object goes in `auth` when adding the credential through the Claude Tag API, which is in beta and open to Claude Enterprise organizations only.